**Building a results screen** — I want to show details about each file from a Claude Managed Agents run and pull the real bytes only when a user clicks. Does the API split those, or is it one fetch?

They are two separate requests in the Files API, which suits your screen. `GET /v1/files/{id}` returns the file's metadata, the information about the file. Appending `/content`, as in `GET /v1/files/{id}/content`, downloads the file itself. Use the first while rendering a row and the second in the click handler.

Both methods live under `client.beta.files` in the TypeScript SDK, and both take the file's ID:

```ts
const metadata = await client.beta.files.retrieveMetadata(id);
const response = await client.beta.files.download(id);
```

The download call gives you a `Response`, whereas `retrieveMetadata` gives you the metadata.